Before starting the document chatbot in Claude Academy's course "Building with the Claude API", Imani opened a database installer out of habit. As a data engineer, she assumed that any program which reads and edits files needs somewhere permanent to keep them.

She can close the installer. In this project all documents are stored in memory for simplicity, and no database is required. The documents are document.pdf, spreadsheet.xlsx, report.txt and spec.md. Access to them goes through the custom Model Context Protocol (MCP) server, the component that manages document operations. That server will provide two tools: one for reading document contents and another for updating them. The starter project does not include these tools yet, and Imani builds them as the course continues.